Missing `host.name` and `host.id` in Claude Code telemetry can come down to the kind of session. Cloud sessions in an Anthropic-hosted environment never carry these OpenTelemetry attributes. Desktop SSH sessions need the setting on the remote machine. Local sessions launched from the desktop app ignore the value in your shell profile, even though certain other variables do carry over, so it belongs in user or managed settings. The setting in question is `OTEL_RESOURCE_INCLUDE_HOST=1`, supported from v2.1.326.